**Why order matters when customer tokens change workspaces**

Tokens refreshed before `auth.claude.com` learns of a new workspace can keep running in the old one, so a Linked billing (beta) app pauses a few minutes mid-migration. Before the pause, the billing account, called the operator service account, must belong to the new workspace, which is then selected and saved with **Change workspace** on the **Client authentication** tab. After the pause, customers holding refresh tokens get their OAuth tokens refreshed, and customers without one approve again with the same scope. Archiving the old workspace, if it's unneeded, comes last. These six steps replace the app's default workspace.